**The Claude Tag API key**

The API key for the Claude Tag API (beta, Claude Enterprise plan) can be created only by the organization's primary owner, in Organization settings > API at claude.ai/admin-settings/api-access. To manage bundles, the collections of credentials and domain rules that Claude uses in Slack channels, the key needs two scopes: `read:claude_tag` and `write:claude_tag`. Requests send it in the `x-api-key` header, for example from an `ANTHROPIC_API_KEY` environment variable. Limit who holds a key with `write:claude_tag`, because it can change credentials and network access that people added in claude.ai.